# Commit history of a small async tools client

Four commits built this Python client for async tools in Claude Managed Agents (beta, header `managed-agents-2026-04-01`). It assumes `client = Anthropic()`, a `session_id`, and a `run_deploy` function holding the deployment code.

**Commit 1: add one helper for every user message.** The opening request and the later follow-up have the same shape, so they share a function.

```python
def send_message(text):
    client.beta.sessions.events.send(
        session_id,
        events=[{"type": "user.message", "content": [{"type": "text", "text": text}]}],
    )
```

**Commit 2: listen before speaking.** The stream is opened first, and the first message goes out inside the `with` block. Whatever the agent says arrives in `agent.message` events, in content blocks of type `"text"`.

```python
with client.beta.sessions.events.stream(session_id) as stream:
    send_message("Deploy main to staging.")
    for event in stream:
        match event.type:
            case "agent.message":
                for block in event.content:
                    if block.type == "text":
                        print(block.text)
```

**Commit 3: execute the tool and report back.** A custom tool runs in the client's code. Its outcome returns as an event with four fields: `type`, `custom_tool_use_id`, `content` and `is_error`.

```python
def deploy(call_id, tool_input):
    try:
        text, is_error = run_deploy(tool_input), False
    except Exception as error:
        text, is_error = f"Deploy failed: {error}", True
    client.beta.sessions.events.send(
        session_id,
        events=[{
            "type": "user.custom_tool_result",
            "custom_tool_use_id": call_id,
            "content": [{"type": "text", "text": text}],
            "is_error": is_error,
        }],
    )
```

**Commit 4: hand the call to a thread.** The `agent.custom_tool_use` event carries the tool's `name`, the call's `id` and the arguments in `input`. The thread does the work and sends the result, which leaves the loop free to read events and send the follow-up. This case skips the permission outcome, so it suits only tools on `always_allow`.

```python
            case "agent.custom_tool_use" if event.name == "deploy":
                threading.Thread(target=deploy, args=(event.id, event.input)).start()
                send_message("While that runs, draft the release note.")
```

Exit handling for the status events is still to be written.